A Claude-powered email triage tool is graded two ways, each pass or fail: valid formatting and correct routing. The developer cares about routing, but the report keeps leading with formatting.

List order is the cause. In the `/claude-api hillclimb` workflow, which improves an app against a fixed eval, a report with multiple metrics picks its headline from the `metrics` list in the state file `_state.json`. It takes the first metric whose kind is `binary`. If none is binary, it takes `metrics[0]`. Moving routing ahead of formatting fixes the headline:

```json
{ "metrics": [
    {"id": "routing", "kind": "binary", "label": "Routing"},
    {"id": "format",  "kind": "binary", "label": "Format"}
] }
```

A `judge` or `float` metric placed first would still not be the headline while a binary one is in the list.